**Someone told me Calendly in Claude has nothing for handling people who don't turn up. True?**

That isn't true. The Calendly listing in the Claude marketplace includes three tools for invitee no-shows:

```
meetings-create_invitee_no_show
meetings-get_invitee_no_show
meetings-delete_invitee_no_show
```

Their names give the three actions: create, get and delete. Each ends in `invitee_no_show` and begins with `meetings-`, the prefix shared with tools such as `meetings-list_events` and `meetings-get_event_invitee`. When searching the tool list, look for "no_show" with an underscore, since that is how the term is spelled in all three identifiers.